Some Zoom integrations replace their 1-hour access token by presenting a refresh token, which obtains a new access token without the user authorizing again. That refresh token commonly lasts about 90 days, although the duration can vary and change. According to the Zoom plugin's oauth skill in Anthropic's knowledge-work-plugins repository, this pairing of tokens and this renewal strategy belong to User OAuth and Device Flow.